**Q: Where is Claude meant to look for guidance on creating the actual PowerPoint file when it makes a strip profile?**

In the PPTX skill. The fsi-strip-profile skill, part of the investment-banking plugin in Anthropic's anthropics/financial-services GitHub repository, ends with this note: "Reference the **PPTX skill** for PowerPoint file creation." The fsi-strip-profile skill itself defines the strip profile, a company profile of 1-4 information-dense slides for pitch books, deal materials and client presentations. It covers the workflow, the four-quadrant first page, font sizes, PptxGenJS chart and table examples, and a quality checklist, and it points Claude to the PPTX skill for the file creation.